**Q: If an agent gets me a simulation result through an MCP server, how would I ever rerun it later and get the same answer? Does anyone own that question?**

The Scientific Computing Interest Group of the Model Context Protocol (MCP) community has that question in scope under the name "reproducibility and provenance." The subject is how to capture what you would need to reproduce a computational result obtained through MCP: the parameters, the software versions, the solver versions, and any other inputs. As an interest group, it gathers use cases to learn whether gaps exist that warrant an extension or a protocol improvement. Its initial agenda includes an open item on provenance and versioning metadata for computed results, so your rerun scenario fits the discussion directly.